**Configure Third-Party Inference in Claude Desktop for Claude for Government**

Configure Third-Party Inference is the Claude Desktop window used to point a single copy of the app at Claude for Government. To reach it, open the app without signing in, enable Developer Mode from the Help menu, and then choose it from the Developer menu. In the window, select Source and enter the bootstrap address, the value that directs the app to Claude for Government. Leave every other setting unchanged and apply the changes.